The Security posture page can be turned off and on, and the Activity Feed of Anthropic's Compliance API does not record each time that this happens. The feed's Security posture activities describe changes to attestations, the values recorded for an organization's security controls. A detection rule built on the feed should not be relied on to notice that the page was turned off or turned on.